**Q: Am I right that an asset-comps map states its research date up front and says it isn't investment advice?**

Yes. The competitive map template of the asset-comps skill in Anthropic's anthropics/life-sciences repository puts an "As of" line directly under the title:

```markdown
**As of**: [`researched_on` from findings.json]. A research aid built from the cited sources. It isn't investment, medical or regulatory advice. [If the indication was assumed and not given, say so here.]
```

The date is the `researched_on` value from findings.json, the file of research findings that the map draws on. The disclaimer is wider than investment, since it also covers medical and regulatory advice. The same line has one conditional duty: when the indication was assumed and not given, the map says so there.